# Schema notes: choosing a primary key for Claude Tag channel rows

A table that mirrors channels from the Claude Tag API (beta, Claude Enterprise organizations only) has two candidate keys: the API's `slch_` ID, or Slack's own workspace and channel IDs. Choose Slack's pair and treat the `slch_` value as a column that can be refreshed.

```python
client = anthropic.Anthropic()

channel = client.beta.organization.claude_tag.slack_channels.retrieve(
    "slch_011CZkZmRt4vNq8sHbYw2KdX"
)

key = (channel.slack.workspace_id, channel.slack.channel_id)
```

This Python call returns `404` once the ID in it has changed. With the pair saved, List Slack Channels filtered by `slack_workspace_id` and `slack_channel_id` finds the channel again.

**What changes an ID.** Exactly two events alter a `slch_` or `slws_` ID: removal followed by a new setup, and replacement, which can occur when someone sets a channel up again in claude.ai while read-only mode is off.

**Which rows face replacement.** Only channels that were set up with no settings and have had no setting stored and no Claude Tag Bundle attached since. A code channel's starting model isn't counted as stored. A reply mode picked by a person in Slack isn't either, even if reads return it.

**Column constraints to avoid.**

- The workspace column must accept values starting with `E`. A channel shared with a whole Enterprise Grid (Slack's group of workspaces under one company) can be stored under the Grid's Slack org ID, and listing with that ID as `slack_workspace_id` retrieves it.
- An "is group direct message" column can't be filled from a read. Once Claude is used in one, it's listed and readable like a channel, with an ID of the same form and no marker field. A rejected change's error message reveals it.